**Q: Okay, I've highlighted some text with `v` in Claude Code's vim mode. What can I do to it now?**

Visual mode (entered with `v` for characters or `V` for lines) applies these keys to the selection:

- `d` or `x` deletes it, `y` yanks (copies) it, and `c` or `s` changes it.
- `p` or `P` overwrites it with the register's contents.
- `r{char}` turns each selected character into `{char}`.
- `~` toggles case, `u` lowercases and `U` uppercases.
- `>` and `<` indent and dedent the selected lines, and `J` joins them.
- `o` swaps the cursor and the anchor.
- Text objects like `iw`, `aw` and `i"` select that object.

Watch out for `u`: it means undo in NORMAL mode, but here it lowercases the selection.